Pushes to `main` had always reached the Claude API from a comic-reader app's GitHub Actions workflow. Then the team moved the job behind a GitHub environment called `staging`, and authentication began to fail with a `401`.

Under Workload Identity Federation (WIF), a federation rule matches the `sub` claim of GitHub's identity token before Anthropic issues an access token. A `sub` format that does not match the rule is the most common GitHub Actions-side cause of a failed exchange, because the trailing segment varies by event:

```text
repo:<owner>/<repo>:ref:refs/heads/<branch>
repo:<owner>/<repo>:pull_request
repo:<owner>/<repo>:environment:<name>
```

The rule's `subject_prefix` still ended in `ref:refs/heads/main`, while the gated job now presents `environment:staging`. The Claude Console's authentication history entry shows the reason `match_subject_prefix` in this case. Matching `repo:your-org/your-repo:environment:staging` fits the new run. Loosen the prefix to `repo:your-org/your-repo:*`, paired with a `claims.ref` constraint, only if one rule must cover multiple event types.